**Q: Our long-running C# assistant currently calls `client.Messages`. I'd like to add context editing or compaction, and maybe point it at an MCP server by URL. Can I stay on that path?**

Those types belong to the other path. The Anthropic C# SDK treats the context-editing configs, the compaction configs and `BetaRequestMcpServerUrlDefinition` (the MCP server URL definition) as beta-endpoint types. They are declared in `Anthropic.Models.Beta.Messages` and are used with `client.Beta.Messages.*`, while `client.Messages.*` works with non-beta types.

```csharp
using Anthropic.Models.Beta.Messages;
```

`BetaMessage` is in that namespace as well, so expect to meet it once you move the call. Remember to rebuild the request with the `MessageCreateParams` from `Anthropic.Models.Beta.Messages`, since the non-beta class of the same name goes with `client.Messages.*`.